When a request to delete an environment in the Claude API fails with HTTP status 400, check `error.details.error_code` in the response body to tell the specific errors apart. For the beta Delete Environment endpoint (`DELETE /v1/environments/{environment_id}`), that field may hold `organization_on_hold` or `claude_code_key_creator_not_member`. Error handling should also cover the general HTTP errors, since any method can return those.